The head of customer support at a software vendor has a wish list for Zoom's chat bot and wants to see which items match recognized patterns before briefing developers.

The `build-zoom-virtual-agent` skill in the partner-built Zoom plugin for Claude (`anthropics/knowledge-work-plugins`) names five high-level Zoom Virtual Agent scenarios:

- a website campaign launcher with contextual customer attributes
- mobile app WebView chat with a native close/handoff bridge
- external URL handling via a system browser versus in-app browser policy
- knowledge-base sync from external systems using a custom API connector
- a cross-team support flow that escalates from bot to live support with a handoff payload

Her wish to pass customers from the bot to staff matches the fifth. Importing articles from the company's own help system matches the fourth, and deciding where tapped links open matches the third. The skill also links to `scenarios/high-level-scenarios.md`.